**Which parts of a Compliance API error can I depend on long term?**

*I'm writing an integration that nobody will touch for a couple of years.*

Depend on the HTTP status code and `error.type`. Those are the values the Claude Compliance API treats as part of its contract, so your branching logic belongs on them. The `message` string is steady enough to quote in a runbook, but it might be reworded over time, and a string comparison could then stop matching.

A few responses share both a status and a type. To separate those, read `error.details.error_code` when the response carries it. When no code is present, the message is what tells them apart, so limit message matching to those few cases.